**Q: Some of our Claude Enterprise groups come from our identity provider and some were made by hand by admins. How can I tell which is which from the API?**

Look at `source_type` on the `RBACGroup` object. It records how the RBAC Group was created and takes one of two values:

- `"scim"`: the group was provisioned by the identity provider.
- `"direct"`: the group was created directly, for example in the organization's admin settings.

Groups made through the Claude API with `POST /v1/organizations/rbac_groups` also get `"direct"`. That means the field separates identity-provider groups from the rest, but an admin-made group and an API-made group carry the same value. The RBAC Groups API is available to Claude Enterprise organizations only.